**How should incident impact be worded? Percentage first?**

Not first. The `incident-investigate` checklists in the claude-tag-oncall plugin say to state the impact as what people experience, for example "can't check out", and only then give the share affected. A reader learns what is broken for users before seeing a figure for how many are hit.

To judge how broad the impact is, the checklists distinguish five cases: everyone, a region or cohort, one customer, internal only, and nobody yet. Breadth is the first of the questions that the checklists suggest when reasoning about severity, and a team's own severity levels take precedence over that generic guidance.